**Q: We're moving our app to a newer Claude model. I figured I'd just swap the model ID. Is there anything that walks me through it more carefully?**

A model migration can involve breaking changes and behavior shifts beyond the ID, and there is a subcommand for it. The `claude-api` skill is an open-source Agent Skill, bundled with Claude Code, that gives Claude reference material for the Claude API. Invoke its migration guidance by typing:

```text
/claude-api migrate
```

The `migrate` subcommand provides step-by-step guidance for moving Messages API code to a newer Claude model. It covers both the breaking changes and the shifts in behavior that come with the move.